Knowing whether a Claude-based classifier works requires labeled test data with known answers. Each test query goes through the classification function, and the category that comes back is checked against the category that was expected. The pattern of matches and mismatches measures effectiveness and points to what needs improving. The Claude Cookbook guide "Classification with Claude", published May 19, 2024, follows this procedure for its 10-category insurance ticket classifier under the name testing and evaluation.